`web_fetch_tool_result` is the block that delivers the outcome of a web fetch in a streamed Claude Messages API response. It appears in a `content_block_start` event, and its `tool_use_id` equals the `id` of the `server_tool_use` block that made the call. In a successful fetch, its `content` is a `web_fetch_result` holding the `url` and a `document` block. In this example the document's `source` is plain text, with the page text in `data`:

```sse
event: content_block_start
data: {"type": "content_block_start", "index": 2, "content_block": {"type": "web_fetch_tool_result", "tool_use_id": "srvtoolu_xyz789", "content": {"type": "web_fetch_result", "url": "https://example.com/article", "content": {"type": "document", "source": {"type": "text", "media_type": "text/plain", "data": "Article content..."}}}}}
```